A container port's IT team wants a weekly sheet of Claude roles and the settings in effect. The developer reasons that a credential with "admin" in its name must be the most powerful one, creates it in the Claude Console, and is refused.

On the Compliance API, organization metadata is read with the scope `read:compliance_org_data`. A Console Admin API key (`sk-ant-admin01-...`) created on the Admin keys page of the Claude Console can't hold that scope, so generating another one there changes nothing.

The fitting credential is a Compliance Access Key (`sk-ant-api01-...`) created with `read:compliance_org_data` selected. It is the fix for the organizations, roles, groups and effective-settings endpoints and for the Security posture endpoint. Select the scope during creation, because it cannot be added later. A standalone Claude Console organization, one without a parent organization, cannot create this type of key.